A parking-permit portal has one Java class that both staff code and Claude populate. The `approved` flag should be set only by clerks, yet it appears in what Claude is asked to fill in, while the private `zone` field never does.

The explanation is member visibility. For structured outputs (JSON replies that follow a schema), the Claude Java SDK derives the schema from the class: `public` fields and `public` getter methods are included by default, and non-`public` ones are excluded. Two Jackson annotations override that:

```java
static class PermitApplication {
    public String plate;

    @JsonIgnore
    public boolean approved;

    @JsonProperty
    private String zone;
}
```

`@JsonIgnore` takes the `public` member `approved` out of the schema. `@JsonProperty` brings the non-`public` `zone` in. The schema now holds `plate` and `zone`, both required. Pass the class with `.outputConfig(PermitApplication.class)`, and leave at least one property in it, or validation fails.